Sending `"state_changes": []` gets rejected by the Claude API, so a browser call without side effects should leave that field off. The same idea works one level up: having no tab state to report is expressed by not including the tab report. Three further mistakes make the report invalid, namely attaching it to the result of a non-browser tool, putting two in one `tool_result`, and pairing it with `is_error: true`. All of this applies to the `browser_state` block of the browser use tool (`browser_toolset_20260801`).